An infrastructure administrator serves Claude Desktop's configuration from an internal bootstrap server, the server the app fetches its settings from. She publishes the company's plugin catalog on that same server and would prefer not to issue a separate credential just for the catalog.

On third-party (3P) deployments, Claude Desktop v1.37937.0, released on 2026-08-25, changed `allowedPluginMarketplaces` to cover this. A `url` marketplace hosted on the bootstrap server's own origin can use `credentialKind: "inferenceCredential"`. It is then fetched with the same sign-in that the app already uses for its bootstrap configuration. The change was described for `url` marketplaces on that origin, so she keeps the catalog there and sets `credentialKind: "inferenceCredential"` on its entry. `allowedPluginMarketplaces` was in beta at the time, and v1.40609.0 (2026-08-27) removed the Beta mark.